On Monday morning a software tester finds that last Thursday's attendance record needs fixing, wants to know how many days off remain, and needs last month's pay statement for a rental application. His employer uses Darwinbox for HR. With the Darwinbox MCP server connected to Claude, an employee can check balances, apply for leave or work from home (WFH), regularize attendance, raise helpdesk tickets and pull payslips. The tester can therefore ask Claude for his leave balance, regularize Thursday's attendance and pull the payslip. Regularizing changes data in Darwinbox, so Claude shows the details and asks him to confirm before filing. The tools he sees depend on what his organization has enabled for him.